**Q: What's a Safety Analysis Dataset in the clinical-trial-protocol skill's template?**

It is the dataset that defines the subset of participants for whom safety analyses will be conducted. The description appears in Section 9.3, Populations for Analyses, of `FDA-Clinical-Protocol-Template.md` in Anthropic's anthropics/healthcare repository. The template's example is participants who took at least one dose of study intervention, meaning the drug, biologic or device under study. That one-dose criterion is given as an example. The Safety Analysis Dataset is one of several datasets the template lists as a guide, alongside the Intention-to-Treat, Modified Intention-to-Treat and Per-Protocol datasets.